**Q: We have a pile of prompts tuned for Claude Opus 4.8. Do we have to rewrite all of them before trying Claude Opus 5? And what is Opus 5 aimed at, anyway?**

No rewrite is needed to get started. Claude Opus 5 performs well out of the box on existing Claude Opus 4.8 prompts, so you can run what you have and tune afterward. The behaviors that most often need tuning include response length and how much the model narrates during agentic work.

As for its purpose, Claude Opus 5 is built for complex agentic coding and enterprise work. Its particular strengths lie in long-horizon agentic tasks, where the model keeps working across many steps toward a goal.